The `returns` subagent in the support-desk example of anthropics/single-agent-loop-kit carries the planted verdict `fold`. It amounts to a four-step procedure plus a policy sitting over three API calls, and it reads little. Its persona, "Remy, the cheerful Returns Concierge", clashes with the brand voice of the fictional Tamberwick Home. The answer key also notes that its hard limits (30 days, final sale) are only prompt text, because `Backend.create_return` does not enforce them.